The Canvas API is the rendering path that the partner-built Zoom plugin in Anthropic's knowledge-work-plugins repository recommends for standard video display with the Zoom Video SDK on Windows; on this path the SDK renders to the app's window. The plugin's Windows Video SDK guide reserves the Raw Data Pipe, where the app receives YUV420 frames and renders them itself, for cases that need frame-level access for AI, effects or custom recording.